A freelance developer, Sam, wants three things from his refactoring script: to pick up yesterday's conversation, to try a risky idea without continuing the original session, and to be able to rewind file edits.

Each maps to a boolean option of `query()` in the TypeScript Agent SDK, and all three default to `false`:

- `continue: true` continues the most recent conversation.
- `forkSession: true`, used when resuming with `resume`, forks to a new session ID instead of continuing the original session.
- `enableFileCheckpointing: true` enables file change tracking for rewinding.

For the risky experiment, Sam writes:

```typescript
import { query } from "@anthropic-ai/claude-agent-sdk";

const sessionId = process.argv[2]; // UUID of the saved session

for await (const message of query({
  prompt: "Try the alternative design",
  options: {
    resume: sessionId,
    forkSession: true,
    enableFileCheckpointing: true,
  },
})) {
  console.log(message);
}
```